**Q: I believe I can cap how long Claude goes back and forth in the Claude Code Base Action by passing a flag through `claude_args`. Is that how it's done?**

Yes. The Claude Code Base Action limits the number of conversation turns when you add `--max-turns` to `claude_args`, the input that passes flags to the Claude CLI. This step sets a limit of 5 turns:

```yaml
- name: Run Claude Code with limited turns
  uses: anthropics/claude-code-base-action@beta
  with:
    prompt: "Your prompt here"
    claude_args: |
      --allowedTools "Bash(git:*),Read,Glob,Grep"
      --max-turns 5
    anthropic_api_key: ${{ secrets.ANTHROPIC_API_KEY }}
```

The multi-line `claude_args: |` block lets `--max-turns 5` sit on its own line beside other flags, such as `--allowedTools` here.